To find community plugins for Claude Code while recommending automations for a codebase, Claude is directed to use web search. The instruction comes with a note that the plugin list Claude carries for this job contains plugins from the official repository only. That list is the plugins reference of the claude-automation-recommender skill, found in the claude-code-setup plugin of anthropics/claude-plugins-official.